**Five mistaken assumptions about upgrading to `anthropic` Python SDK 1.x**

**"Only application code needs editing."** Tests, documentation, README snippets and notebooks inside the upgrade's scope are edited along with SDK call sites, and an edited test has to keep checking something real. The boundary lies at code the project does not own: installed packages and vendored third-party code are left alone.

**"Notebooks can't be searched like code."** A Jupyter `.ipynb` file is JSON, and text searches match inside its cell sources. The edits go into those source strings, `%pip install` lines included, and the file must still parse as JSON afterward.

**"If the mocks broke, something would complain."** Version 1.x uses `httpx2` in place of `httpx`, and whatever patches the older library stops seeing SDK requests silently. That applies to `respx`, `pytest_httpx` / `httpx_mock`, `vcr` and `MockTransport`. It equally applies to tracing and APM (application performance monitoring) hooks, namely Sentry's `HttpxIntegration` and the `HTTPXClientInstrumentor` in `opentelemetry.instrumentation.httpx`.

**"Every match is a change."** A name can coincide with an upgrade signal and have no link to the SDK. An `httpx` request to a payments service, an import of `urllib.parse`, a pydantic `.parse_obj` call and a thermostat's `temperature` variable all remain as they are.

**"`output_format` is gone."** The helper form `output_format=Model` carries over to 1.x without change. The uses that the upgrade touches are raw dictionaries, `output_format={...}`, so each match has to be sorted by what it passes.